**Platform features outside every retention arrangement**

Agent Skills, batch processing, the Files API, the MCP connector, MCP tunnels (a research preview), programmatic tool calling, and dynamic filtering for web search and web fetch are all rated "No" twice in the Claude Messages API. They qualify for neither form of zero data retention (Legacy ZDR or Enterprise Frontier Safeguards ZDR, which is in beta), and they don't qualify for HIPAA readiness. Data that one of these features handles falls outside a ZDR arrangement and follows that feature's own documented retention policy.